Leadfeeder, whose connector for Claude provides business contact data from its B2B database, gives individuals three options regarding its processing of their personal data: they can request removal, object to processing, or opt out. Each can be done at https://privacycockpit.leadfeeder.com/ or by contacting privacy@leadfeeder.com. Leadfeeder's Privacy Center, at https://www.leadfeeder.com/privacy/privacy-center/, holds more information.